Claude Fable 5.2 (`claude-fable-5-2`) produces thinking blocks that no earlier-released model can read, and that includes its direct predecessor, Claude Fable 5.1. Compatibility does run in the other direction under certain conditions: Claude Fable 5.2 reads the thinking blocks of those earlier models on the Claude API and, where it is offered, on Google Cloud Vertex AI. This one-way behavior is among the breaking changes from Claude Fable 5.1.